Locker assignments at a climbing gym go through a function inside the gym's own membership app. The owner wants an agent to assign lockers to new members. The developer's first idea was to have the agent print "ASSIGN 42" and parse that text.

Custom tools in Claude Managed Agents cover this case. Of the three tool types, they are the one whose calls the developer's application handles. Anthropic's orchestration layer runs MCP tools, and the prebuilt tools come from `agent_toolset_20260401`.

The exchange uses two events:

1. The agent emits `agent.custom_tool_use` when it wants the tool called.
2. The membership app reads the event's `evaluated_permission`.
3. If the call is allowed, the app runs its locker function.
4. The app sends the outcome back in a `user.custom_tool_result` event.

Step 2 can't be skipped, since the tool is run only for allowed calls.